A parallelization workflow avoids a specific pitfall in prompting Claude: packing detailed criteria for many options into one prompt. With such a prompt, Claude might get distracted trying to consider all the pros and cons of each option at once. The workflow instead gives each option its own specialized request, runs those requests in parallel, and gathers the results in a final aggregation step.